A logistics team has a route-planning service in TypeScript that calls several Claude models, some recent and some older. They want each model to reason before answering, and they are unsure whether one shared setting suits all of them.

The Claude API's `thinking` parameter has two forms, and the model generation decides which to send. Claude Fable and Mythos 5/5.1/5.2, Opus 4.6 and later, and Sonnet 4.6 and later use adaptive thinking, written `thinking: {type: "adaptive"}`. Older models use `thinking: {type: "enabled", budget_tokens: N}`, where `N` is a number of tokens set by the caller. The service should therefore pick the form per model. For a current model the request looks like this:

```typescript
const stream = client.messages.stream({
  model: "claude-opus-5-6",
  max_tokens: 64000,
  thinking: { type: "adaptive" },
  messages: [{ role: "user", content: "Plan a delivery order for five stops" }],
});
```

Sending the `budget_tokens` form to Claude Opus 5.6 returns a 400 error.